**Q: After initialising the claude-for-legal IP portfolio register, I only see a few deadlines per asset. I take it that's deliberate, and the distant renewals get worked out later?**

That's right. During initialisation, the `/ip-legal:portfolio` skill in Anthropic's IP Counsel plugin tells Claude to fill each asset's `next_deadlines` list with only the two or three closest upcoming items. Deadlines further out, such as 10-year renewals that are decades away, are not stored speculatively in `portfolio.yaml`. They are computed on demand during reports, which you run with:

```
/ip-legal:portfolio --report
```

A short `next_deadlines` list therefore doesn't mean that the asset has no later obligations.